**Why do Purview labels in my Activity Feed results have GUIDs but no readable names?**

The Compliance API returns `label_name` only in file metadata and on the files of chat messages, not in the Activity Feed (`GET /v1/compliance/activities`). To show a name, take `label_id`, the label's lowercase GUID, and look up the display name in Microsoft Purview.

That lookup is worthwhile even where `label_name` is returned. The value is the name that the file gives the label, at most 256 characters, and it can differ from the display name in Microsoft Purview. It is null or absent when no name was recorded, for example because the file stores no usable name or was uploaded before Anthropic began recording names.